`anthropic.ToolUnionParam` is the element type of the `Tools` slice in a Claude Messages API request made with the Anthropic Go SDK. A tool definition written as `anthropic.ToolParam` has to be wrapped in this union first. The union's `OfTool` field holds a pointer to the definition. Below, `addTool` is an `anthropic.ToolParam` value declared earlier.

```go
tools := []anthropic.ToolUnionParam{{OfTool: &addTool}}
```